Back from a long lunch, a developer reruns the Ruby script that drafts allotment-society minutes with Claude. It worked that morning after signing in through the `ant` command-line tool, nothing in the code has changed, and now each call ends in a 401. Creating an API key looks like the obvious escape.

A key isn't needed. Through at least version 2.22.0, the `anthropic` Ruby gem reads a sign-in made with `ant auth login` but never renews it. Once the `expires` time shown by `ant auth status` has passed, calls to the Claude API fail with a 401, although the sign-in itself is still good. Running `ant models list` renews it.

```bash
ant auth status   # compare the expires time with now
ant models list   # renews the sign-in
```

If the second command fails, sign in again with `ant auth login`. Inside Claude Code, type it at the prompt as `! ant models list`.